Preserved thinking on the Claude API ties each replayed `thinking` block, through its `signature`, to the conversation before it and to the previous thinking block. Two client-side changes to those blocks break verification, and they damage different ranges. Deleting a block from the middle of the history invalidates every block that comes after it. Restoring a block that had been removed invalidates the blocks the model produced during its absence. Trimming from the start or the end, or removing all thinking, is allowed as long as the kept blocks remain an unbroken run.